Zero Data Retention, the HIPAA configuration, and customer-managed encryption keys each rule out PR Steward: a Claude organization with any one of them can't use this pull request repair agent. Other organizations need a Team or Enterprise plan, the plans that carry the public beta. The repositories must be on github.com or on a GitHub Enterprise Server instance that is connected and uses port 443.